Review by the Model Context Protocol's core maintainers was already slow, often a matter of months, when the extension framework was designed. Sending official extensions through that same queue would have made it a bottleneck for optional features outside the core protocol. To let those extensions develop on their own, SEP-2133, the Extensions proposal created on 2025-01-21, delegates their review and does not make core maintainer review a requirement. This describes the design as accepted when SEP-2133 reached Final status, and any later protocol changes are not captured in it.